After limiting how much the stronger model may write per consultation, the developer of a grant-writing assistant worries that some plans get cut short. The guidance arrives encrypted, so she can't check by reading it.

In the Messages API advisor tool (beta header `advisor-tool-2026-03-01`), an executor model consults an advisor model, and setting `max_tokens` on the tool definition adds a `stop_reason` field to the result. Both variants carry it, the plaintext `advisor_result` and the encrypted `advisor_redacted_result`:

```json
{
  "type": "advisor_redacted_result",
  "encrypted_content": "EqQBCkYIBRgCIiQ5...",
  "stop_reason": "max_tokens"
}
```

The field reports why the advisor's sub-call ended. It is typically `"end_turn"`, and it is `"max_tokens"` when the cap was hit, so counting the latter shows how often advice is cut off. The values are the same as those of the top-level Messages API `stop_reason`. Without `max_tokens` on the tool definition the field is omitted, so code should treat it as optional.